**Team connections and personal connectors: two kinds of access in Claude Tag**

Claude Tag works in a channel with one of two kinds of access. Team connections are tools linked to the channel; in them Claude has its own account and acts as itself, which lets the team see who did what. Personal connectors are tools a person set up in their own Claude account; in those, Claude acts under that person's name and only for that person.